**Scribe batch mode**

Batch mode of Zoom AI Services Scribe is intended for long recordings or many files, as described in the Scribe Transcription Pipeline use case of the partner-built Zoom plugin for Claude. Work is submitted to the jobs endpoint:

```text
POST /aiservices/scribe/jobs
```

After submission, the job is monitored in one of two ways: by polling or by webhook notifications.